How much of a speed gain came from spending more, and how much came from changes that added no money? A Claude API latency report can answer that only by placing two results together: the best at no more than the current cost, and the best within the user's cost limit. The gap between them is what the additional dollars buy. A report that shows just the quicker, pricier setup conceals the contribution of every other change, and that error is called "leading with the paid lever".